Twenty-four hours is the window that matters for automatic starts on a github.com pull request from a bot listed in the repository's `steward:` block. The clock runs from the latest of these events: opening, reopening, marking ready for review, or a push. Without a check failing inside that window, Claude Code's PR Steward stays idle, and a `@claude steward` comment is how you bring it in.